**Checklist: cleaning up an old Claude Code configuration**

Long-lived configurations collect keys that were removed, have a newer form, or overlap with another key. Work through this list against your Claude Code settings files and against `~/.claude.json`, the global config file.

**Removed keys**

- [ ] `taskOutputMaxChars`. Claude Code v2.1.277 removed it. The key sized the `TaskOutput` tool, and that tool was removed in the same version. Delete the entry if you run v2.1.277 or later.
- [ ] `teammateDefaultModel`. This one was removed in v2.1.234. It was a global config key, so look for it in `~/.claude.json`. Keep `teammateMode` if you have it: that key chooses how agent team teammates display, it is still current, and it goes in any settings file.

**A key with a newer form**

- [ ] `voiceEnabled`. This is the older single-key way to turn on voice dictation, and it is still a listed setting. The `voice` key also turns dictation on and adds a choice between hold mode and tap mode, so use `voice` when the mode matters to you. Either key can go in any settings file.

**Overlapping keys**

- [ ] `verbose` alongside `viewMode`. The first replaces truncated summaries with full tool output. The second fixes the view each session starts in, which is default, verbose or focus. `viewMode` wins when both are set, so decide which one expresses what you want.

"Any settings file" covers the user file `~/.claude/settings.json`, the project file `.claude/settings.json`, the local file `.claude/settings.local.json`, and managed settings from your organization.